Every request that Tomás's sync job sends is wrapped in a helper that waits and tries again after any failure. One morning he finds that it spent the night repeating the same call for his very large organization and got the same 400 each time.

The call was List Connectors in the Claude API (`GET /v1/organizations/connectors`, sent with `anthropic-beta: ce-connectors-2026-09-16`), which lists the remote MCP servers an organization has added. The body's `error.details.error_code` was `too_many_connectors`. One cause of that code is that the organization has more connectors than the endpoint can list, and retrying will not help. Tomás changes the helper so that it stops on this code and shows the error message to a person.

This beta API serves Claude Enterprise organizations only. It is unavailable to Claude Platform (Claude Console) organizations and to organizations with HIPAA readiness enabled.